**Comparison: Required, Conditional and Suggested Content for Inclusion Criteria**

The NIH/FDA protocol template bundled with the clinical-trial-protocol skill in Anthropic's anthropics/healthcare repository gives eligibility instructions of different strengths. Inclusion criteria, in its definition, are the characteristics defining the population under study, and every potential participant must satisfy them.

| Strength | Instruction |
|---|---|
| Stated as "must" | Include women and members of minority groups in accordance with the NIH Policy on Inclusion of Women and Minorities as Participants In Research Involving Human Subjects. |
| General direction | State in Section 5.1 that individuals must meet all inclusion criteria, then list each criterion. |
| General direction | Define the characteristics required for entry, identify the laboratory tests or clinical characteristics used for enrollment or exclusion, and consider the intervention's risks so they are minimized. |
| Something to avoid | Listing one criterion as both inclusion and exclusion, such as age >18 years old on one list and age ≤18 years old on the other. |
| Conditional | If reproductive status (pregnancy, lactation or reproductive potential, for example) is a criterion, provide specific contraception requirements such as licensed hormonal or barrier methods. |
| To consider | Appropriate consent and assent, willingness and ability to participate in procedures, age range, health status, specific clinical diagnosis or symptoms, background medical treatment, laboratory ranges, and use of appropriate contraception. |

Contraception appears at two strengths. It is one of the categories a writer may consider for inclusion, and specific requirements are expected once reproductive status becomes an eligibility criterion. The list of categories to consider is not exhaustive, since additional criteria should be included as appropriate for the study's design and risk.